**"ENOENT" errors on spawn and the missing working directory**

When a TypeScript program built on the Claude Agent SDK reports "ENOENT" errors while spawning the Claude Code process, the thing to check is whether the agent's working directory exists. Creating it resolves the problem; for the Hello World example, whose working directory is named `agent`, the command is `mkdir -p agent`. The directory in question is the one given to `query()` through the `cwd` option, which determines where the agent runs and must point to a directory that already exists.